**Deciding whether a job belongs in the Claude Message Batches API**

A developer who has a pile of Claude Messages API requests can send them through the Message Batches API (`POST /v1/messages/batches`), which processes them asynchronously for half of what they would cost at standard prices. Three questions settle whether a job fits.

*Can the job wait?* Batches usually finish in under an hour, but one may take as long as 24 hours. A nightly classification run tolerates that delay. A chat interface with a person waiting for the reply does not.

*Does the job need ordinary Messages API features?* Most of them carry over. Requests in a batch can use vision, tools and caching, so a job that describes images or defines tools doesn't have to drop those parts to earn the 50% price.

*Does any request depend on an excluded setting?* A batch request can't set any of these:

- `stream`
- `speed`
- `fallbacks`
- `max_tokens: 0`

Async tools are excluded too. That covers both the wait tool and the `status` field on a `tool_result`.

Consider two jobs. The first captions product photos and can be delivered the next day. It uses vision, which batches support, and it can absorb a 24-hour worst case, so it is a good fit. The second sets `stream` to show text as it is generated and relies on `fallbacks`. It can't be batched in that form: either those settings come out, or the requests stay on the regular Messages API at standard prices.